The Model Context Protocol (MCP) gives AI assistants like Claude a standardized way to do four things:

- Connect to external tools and services.
- Access data from various sources.
- Perform actions on behalf of users.
- Maintain security and user control.

MCP is an open standard created by Anthropic. Its scope covers taking action as well as reading data, and it includes keeping the user in control of both.